**Which `gateway.yaml` key enables proxy-only egress on the Claude apps gateway? I've looked everywhere and can't find one.**

There isn't a key for it. Proxy-only egress (v2.1.277 or later), where the gateway sends hostnames to your forward proxy without resolving them, is turned on with an environment variable, so that nothing in `gateway.yaml` can relax the gateway's address check. Set `CLAUDE_GATEWAY_PROXY_IS_EGRESS_BOUNDARY=1` next to the proxy variables:

```bash
export HTTPS_PROXY=http://proxy.corp.example.com:3128
export NO_PROXY=
export no_proxy=
export CLAUDE_GATEWAY_PROXY_IS_EGRESS_BOUNDARY=1
```

The mode also needs `CLAUDE_GATEWAY_ALLOW_LOOPBACK` left off. Use it only with a proxy whose allowlist is at least as strict as the gateway's own check, because a proxy that connects anywhere it's asked removes the gateway's SSRF guard for the requests it carries.